**The `tools` field on a Claude Agent SDK subagent**

`tools` is a field in a subagent definition in the Claude Agent SDK, available in both Python and TypeScript. A subagent is a separate agent instance that the main agent spawns for a focused subtask, and `tools` limits what that instance can do. The field is optional. When a definition leaves it out, the subagent has full access, which means it gets every tool available to subagents. This Python definition omits the field, so it receives the full set:

```python
from claude_agent_sdk import AgentDefinition

helper = AgentDefinition(
    description="Handles general coding tasks",
    prompt="You complete the coding task you are given.",
)
```